# Building an editor agent's `multiagent` value, one layer at a time

An editor agent in Claude Managed Agents should pass fact-finding to a researcher agent and let its workflows use a reporter agent. All three are `anthropic_beta_agent` resources (a beta type) managed by the Anthropic Terraform provider.

**Layer one is the type.** The `multiagent` argument takes an object with exactly one key, a dated type name. With `multiagent_20261001`, an agent can hand work to subagents, start workflow runs and consult an advisor model.

**Layer two is the settings.** `subagents`, `workflows` and `advisor` belong inside `multiagent_20261001`, never directly under `multiagent`.

**Layer three is the lists.** `subagents.enabled.predefined_agents` holds the agents that the editor can delegate to. `workflows.enabled.predefined_agents` holds the agents that a workflow can use. The two settings share one shape:

```hcl
multiagent = {
  multiagent_20261001 = {
    subagents = {
      enabled = {
        predefined_agents = [
          { agent = { id = anthropic_beta_agent.researcher.id, version = anthropic_beta_agent.researcher.version } }
        ]
      }
    }
    workflows = {
      enabled = {
        predefined_agents = [
          { agent = { id = anthropic_beta_agent.reporter.id, version = anthropic_beta_agent.reporter.version } }
        ]
      }
    }
  }
}
```

A setting that should be off holds `disabled = {}` in place of its `enabled` object, as in `workflows = { disabled = {} }`.

Suppose the editor has been applied once, so its `version` attribute is 1. Adding this argument changes the agent, so the next apply publishes a new version and `version` increases. Sessions that name only the editor's ID use the latest version and get the new settings. A session that names version 1 along with the ID stays on version 1.